To estimate the cost of a 120,000-token prompt on Claude Haiku 5.5 that runs only in the US, start from the higher prices that this model charges for prompts over 100,000 tokens, then multiply by 1.1. Using the prices for shorter prompts as the base would understate the bill. The 1.1x factor comes from the Claude API parameter `inference_geo` set to `"us"`, and on Claude Haiku 5.5 it covers long-context prices along with the ordinary ones.